**My provider wants the client secret in the request body, not Basic auth**

*Claude Managed Agents, confidential OAuth client, MCP credential in a vault. The provider says its token endpoint reads the secret from the body. Can the refresh do that?*

Yes. Set `token_endpoint_auth`, inside the `mcp_oauth` credential's `refresh` block, to `client_secret_post`:

```json
"token_endpoint_auth": {
  "type": "client_secret_post",
  "client_secret": "..."
}
```

Confidential clients have two options, and both take a `client_secret`. What separates them is how that secret travels to the `token_endpoint`, the URL where Anthropic posts the `refresh_token` grant. With `client_secret_post` it goes in the request body, and with `client_secret_basic` it goes via HTTP Basic auth. A provider that expects Basic auth needs the same object with `"type": "client_secret_basic"`.